**I quit Claude Code for lunch, resumed the session, and now the lead can't reach my teammates. I thought resuming brought the whole team back?**

Resuming doesn't restart them. Agent teams are experimental, and one of their current limitations is that exiting and resuming leaves in-process teammates stopped. In-process is the default mode, where teammates show up in the agent panel below the prompt input. The lead, the main session that coordinates the team, may therefore find that a teammate it worked with earlier is unreachable. When the lead can't reach a teammate after a resume, tell it to spawn a new one.